# Choosing `warn` or `refuse` for SSH hosts without a sandbox

In Claude Desktop on 3P, the sandbox for a Code session sometimes cannot start on an SSH host. The managed-configuration key `sshHostSandboxUnavailable`, an enum available since version 6.28899.2, settles what happens then.

**Choose `warn`** if sessions should go ahead. They run without the sandbox and show a warning, which is also the default.

**Choose `refuse`** if such sessions should not run. It stops new SSH sessions wherever the sandbox cannot start, and it stops all of them on Windows hosts. An unreadable value counts as `refuse`.

Before relying on `refuse`, answer four questions.

1. *Does the key apply to your configuration?* In an administrator's configuration it does, except when two conditions hold together: `allowedEgressHosts` contains `*` and `allowedWorkspaceFolders` is unset.
2. *Does a launcher on the host locate Claude Code?* On such a host the key has no effect.
3. *Do the host's own managed settings replace yours?* The key then applies only if the settings on that host turn a sandbox on. For this case and the launcher case, host settings can require a sandbox, but they also apply outside SSH sessions.
4. *Where is configuration delivered from?* With a bootstrap server or the Admin Console, the key belongs there and not in MDM.

The key has a narrow job. It offers no protection against the host's account, repository settings, hooks, MCP servers, `!` commands or terminal commands that were approved.